**Scoring account health in Claude Cowork**

When the question is how healthy an account is, rather than what themes run through customer calls, Claude Cowork's Sales plugin has a skill for it. Usage, tickets, NPS and the success plan are the signals it combines into an account health score. A user with the Sales plugin added runs it as `/pipeline-review`.